Claude for Excel, Claude for PowerPoint, and Claude for Word are add-ins that Anthropic announced as generally available, which marked their exit from beta. The same announcement covered a fourth add-in, Claude for Outlook, at a different stage: Claude for Outlook entered public beta while the other three reached general availability.